The escalation-flagger skill in Anthropic's claude-for-legal commercial-legal plugin sorts a contract term into one of three groups by comparing it with the team playbook's fallback range. A term clearly inside the range needs no escalation. A term clearly outside it, or on the playbook's automatic-escalation list, is escalated. An uncertain term, meaning one that is ambiguous, novel, or arguably inside the range only through a stretched argument, is escalated anyway, with the uncertainty noted explicitly.